On a three-person startup team, one engineer builds new features, another writes route-planning algorithms and a third polishes screens. They share one repository and wonder whether their AI coding assistant should work the same way for all of them. Anthropic's guide "Using CLAUDE.md files" (November 25, 2025) suggests matching workflows to the kind of task and recording them in CLAUDE.md, the configuration file that Claude Code brings into every conversation.

The pairings it offers as possibilities are explore-plan-code-commit for features, test-driven development for algorithmic work, and visual iteration for UI changes. The team could list all three in a CLAUDE.md at the repository root, a location the guide describes as the one for sharing the file with a team.